Rosa runs a small translation agency and also maintains the booking site that her clients use. She already pays for an individual Claude Pro plan to draft proposals and research terminology, and she assumed that getting help with the site's code from her terminal would mean buying a second product.

Her existing subscription covers it. Claude Code is a coding tool that gives access to Claude models directly in the terminal or a supported IDE, so she can delegate complex coding tasks while keeping transparency and control. One individual Pro, Max, or Ultra subscription includes both Claude on the web, desktop, and mobile apps and Claude Code. Rosa can keep using Claude for writing, research, and analysis, and turn to Claude Code for terminal-based coding workflows. Members of a Team or Enterprise plan organization follow separate instructions for Claude Code.